**Q: When a model fails cases in my eval, I assume the model is at fault. Is there any point reading the judge's explanations?**

Read them, because an LLM judge's explanation can name the type of mistake, and the cause may be your prompt. In Claude Academy's demo recorded in August 2026, a report said of a county permit renewal, "the team does not anticipate any issues with the renewal." Claude Haiku 4.5 reported that renewal as the top risk when the expected answer was `null`. The judge, a second model grading the answers, explained that a reassuring routine note had been converted into a risk. The mistake traced back to the extraction prompt, which never said what to do when a report names no risk.